Sofia is handing Claude a multi-day framework upgrade in a Slack thread. She lost an unfinished draft once before, and her workaround is a calendar reminder to message the thread every so often so that it never sits idle.

A better safeguard in Claude Tag is to get the work out of the thread's isolated workspace, which is recycled after a period of inactivity. Files that exist only there don't survive, while work pushed to a branch, opened as a pull request, or posted into the thread does. For long-running work, Sofia should ask Claude to commit and push early, or to post drafts into the thread as it goes. She can also write the step into the task's definition of done, the conditions under which the job counts as finished, by making "push the branch" or "post the file" part of the request.